A sysadmin at a manufacturing firm wants a shell script, run from a scheduler, that pulls one hour of events from the company's Claude organization. She needs the exact call.

The Compliance API's Activity Feed serves this through window polling, a GET request to `/v1/compliance/activities` bounded by two timestamps:

```bash
curl --fail-with-body -sS -G \
  "https://api.anthropic.com/v1/compliance/activities" \
  -H "x-api-key: $ANTHROPIC_COMPLIANCE_ACCESS_KEY" \
  -H "anthropic-version: 2026-10-21" \
  --data-urlencode "created_at.gte=2026-04-20T07:00:00Z" \
  --data-urlencode "created_at.lt=2026-04-20T08:00:00Z" \
  --data-urlencode "limit=5000"
```

The `x-api-key` header carries a key with the `read:compliance_activities` scope, and `anthropic-version` is `2026-10-21`. The window starts at `created_at.gte` and ends just before `created_at.lt`, here covering 07:00 to 08:00 UTC on April 20, 2026. The `limit` of 5,000 is the largest page allowed. Her script substitutes new timestamps on each run, keeps the upper bound at least 1 minute in the past, and checks `has_more` in the response.